EFS, short for Enterprise Frontier Safeguards, and ZDR, short for zero data retention, take their own linking route on Amazon Bedrock. To get either one there, start the link from AWS in place of the standard steps for a linked cloud account. The procedure depends on the goal:

| Goal on Amazon Bedrock | Where to begin |
| --- | --- |
| EFS | "Enterprise Frontier Safeguards on Amazon Bedrock" |
| ZDR for your end customers | "Set up ZDR for your end customers" |
| ZDR for your company's own use | Ask your Anthropic account team how to start |